**Q: What's in a ⚠️ flag? Do I have to go back and reread each document from scratch?**

The flags are designed to spare you that. In the privilege-log-review skill from Anthropic's claude-for-legal litigation-legal plugin, a ⚠️ marks an uncertain entry whose privilege designation is kept while an attorney decides. Each flag records two things: the specific open question the attorney has to answer, and the evidence cutting each way, both for privilege and against it. The stated aim is that the attorney can decide "without re-reading the document cold." For an email with a third party present, for example, the question would be whether that person is within the privilege (common interest or agent) or whether their presence waives it.